**What is Anthropic's basic pitch for using Claude in customer support?**

Anthropic's customer support solutions page frames Claude as a way to "Build AI support agents with a more human touch." Its claim is that Claude combines enhanced reasoning with a human-like tone, and that it draws on a company's internal knowledge to take relevant action across systems and tools. So the agent being described does two things: it talks to customers in a natural way, and it acts inside the company's systems using that company's own information. This is Anthropic's description of Claude as a product, and the pitch is not tied to a particular model version.